Two volunteers share a branch on an open-source mapping library. One of them, Kwame, has rewritten his local history and asks Claude to overwrite the remote. He can't remember whether his collaborator pushed anything that morning.

The Blast Radius mod for Claude Code is designed to answer that before the push happens. It holds `git push --force`, and also recognizes the other forms: `-f`, `--force-with-lease` and `+ref`. Its pane then shows the commits that are on the remote branch but missing from Kwame's local HEAD, which are the commits the push would drop. If his collaborator's work appears there, Kwame can press Cancel instead of Proceed.

According to the mod's README, force pushes were checked against its command classifier only and were not run in live Claude Code tests.